**HTTP 200 from the Claude API means I have my answer, right? Reading more fields feels like overkill for a small bot.**

A successful status doesn't tell you that the answer is complete. Every successful Claude Messages API response has a `stop_reason`, and checking it should be routine in any response-handling code, small or large, because the values call for different actions:

- `max_tokens`: output reached your limit, so raise it or continue the response.
- `pause_turn`: a server-tool loop reached its iteration limit, so send the assistant content back.
- `tool_use`: Claude is calling a tool, so run it and return the result.
- `refusal`: Claude declined, which comes back as a normal HTTP 200.

Requests that enable Resumable Messages (beta) follow that feature's own steps for these four values.